Two founders of a small analytics company on a Team plan are comparing ways to get pull requests over the line. One likes running a command in the terminal, and the other wants agents working on the GitHub repository. They ask how each option is charged.

The two are charged differently, according to Anthropic's announcement of November 23, 2026. Running `/ship` in Claude Code, where Claude opens the pull request, reviews it, and works on feedback and failing checks while the session stays open, counts as regular Claude Code usage. The Claude Ship agents, which include PR Steward and Claude Approvals in public beta, are billed on tokens through usage credits, separately from the plan's included usage. The founders budget usage credits for the agents and count `/ship`, which was announced as rolling out, with their other Claude Code use.